**Why prompt suggestions stop as a Claude Code account nears its usage limit**

If the grayed-out predictions in Claude Code's prompt input disappear after heavy use, the cause may be a built-in pause: Claude Code suspends prompt suggestions when an account approaches its usage limit and while it sits at that limit. To keep receiving suggestions in the stretch before the limit, give `CLAUDE_CODE_ENABLE_PROMPT_SUGGESTION` the value `true`. This only postpones the pause, which still applies once you hit the limit.

```json
{
  "env": {
    "CLAUDE_CODE_ENABLE_PROMPT_SUGGESTION": "true"
  }
}
```